Months ago, someone at Daniel's architecture practice gave one Slack workspace its own instructions for Claude. Daniel now wants that workspace to inherit its instructions like the others, without disturbing its remaining settings.

He uses Update Slack Workspace in the Claude Tag beta API:

```
POST /v1/organizations/claude_tag/slack_workspaces/{id}
```

This request changes the settings that a workspace stores, and the update is partial. Leaving a setting out keeps it unchanged. Sending a setting as null clears it, so the workspace inherits it. Daniel sends `instructions` as null and mentions nothing else. Had he included several changes and one value been refused, no setting in the request would have been stored, and he would need to correct the value and send the request again.